An IT generalist at a housing nonprofit keeps reminding colleagues not to open their own Claude accounts with work email, and new ones keep appearing anyway. He wants a setting rather than another reminder.

Both Claude Team and Enterprise plans offer one, in two steps. The organization first verifies its email domain, which involves whoever manages the website domain adding a DNS record. It then turns on Restrict organization creation.

From that point nobody can create a new personal Claude account with a work address. People join the organization's account instead, through one of three routes: an invitation, an invite link, or organization discovery, which prompts staff on the domain to join when they sign up. The restriction concerns the creation of new personal accounts on the verified domain.